An audit-style history panel in a theatre's lighting-design assistant should read like "Spending limit removed" or "One setting changed". The developer planned to compare a full before and after copy of the session, but the "after" arrives with nearly every field missing.

No diffing is needed, because the `session.updated` event in Claude Managed Agents is already a partial payload. It is emitted when a session update changed at least one field, and it carries only the fields that changed. A field that is absent was not changed by that update, so the panel can list exactly what the event contains.

Absence and `null` need separate handling. When the session's budget is removed, the event carries `budget: null`. The panel should test whether `budget` is present in the event and then whether it is `null`; treating a missing `budget` as a removal would log false entries.